Once a hobbyist starts debugging a tricky power supply, a circuit-design assistant tells Claude mid-session to put more work into each answer. Later the long session is condensed, and the developer needs to know whether that setting survives.

It doesn't. The setting is a per-message effort level, carried by a `role: "system"` message. On-demand compaction (Messages API beta, header `compact-2026-09-04`, select models) replaces the summarized messages with a `compaction` block, and a level set inside that range is not passed along. Turns then run at the request's top-level `output_config.effort`, or at the model's default when that field is unset, until some later message sets a level.

To hold the chosen level, set it again in a `role: "system"` message that comes immediately after the next new `user` turn, and retain that message in every following request.